When the start path fails in an app that uses the Zoom Meeting SDK on macOS, the host's token is one of the things to validate. That advice comes from the troubleshooting guide shipped with the Zoom plugin for Claude in the anthropics/knowledge-work-plugins GitHub repository, where the check reads "Validate host token (`ZAK`) for start path." The host token in question is called `ZAK`.